**Testing screenshot sizes without a model call**

A build step can confirm that base64 screenshots will reach a Claude model unresized, with no inference involved. Mark each image block as shown and submit the request for counting: an image that would be resized draws the rejection that the Messages API would give. URL and file ID images cannot be tested this way, since counting refuses them without fetching, and their check happens only in the Messages request. The endpoint that supports this is Token counting.

```json
{
  "type": "image",
  "source": { "type": "base64", "media_type": "image/png", "data": "..." },
  "transformations": { "oversized_image": "error" }
}
```